The `description` field of a plugin version in the Claude Plugins API (Claude Enterprise organizations only) is the manifest's description, or null when none is declared. It can exceed 500 characters, even though that is the limit on `description` in an uploaded manifest. A description that the manifest takes from a `SKILL.md` is cut to its first 500 characters. When the manifest's description is the first 500 characters of exactly one distinct skill `description` in `components`, the version's list of contents, that skill `description` is returned instead.